Her social posts are all queued, but a jewelry maker cannot find her launch email among the scheduled items and wonders whether something failed.

The canva-creator skill in Anthropic's small-business plugin does not stage emails directly. Claude drafts the email content as text, and the owner copies it into their own email tool when ready to send. In the skill's worked example, the Stage 4 handoff to the sample boutique's owner says:

```
Your social posts are scheduled in HubSpot: [link]

Email content for June 5 is drafted above — copy it into your email tool
when you're ready to send. We don't stage emails directly; that lets you
preview the formatting in your sending platform first.
```

The reason given is that the owner can preview the formatting in the sending platform first. The jewelry maker's next step is to copy the drafted subject, preheader and body into her email tool.